**Spot the bugs: a draft that replaces an OAuth token**

The Java draft below tries to put a freshly refreshed Slack token into an existing Claude Managed Agents credential. A credential is an entry in a vault, the object that holds a session's MCP server authentication. The draft has three mistakes. Try to find them before reading on.

```java
client.beta().vaults().credentials().update(vault.id(),
    CredentialUpdateParams.builder()
        .auth(BetaManagedAgentsMcpOAuthUpdateParams.builder()
            .accessToken("xoxp-new-...")
            .expiresAt("2026-05-15T00:00:00Z")
            .refresh(BetaManagedAgentsMcpOAuthRefreshParams.builder()
                .refreshToken("xoxe-1-new-...")
                .build())
            .build())
        .build());
```

**Bug 1: the first argument.** The author copied the shape of `credentials().create(vault.id(), params)`, which leads with the vault ID. The `update` method leads with the credential ID, and the vault ID moves into `CredentialUpdateParams` through `.vaultId(...)`.

**Bug 2: the expiry.** `expiresAt` takes a `java.time.OffsetDateTime`, on creation and on update alike. The timestamp has to go through `OffsetDateTime.parse`.

**Bug 3: a mixed pair.** `BetaManagedAgentsMcpOAuthRefreshParams` belongs with `BetaManagedAgentsMcpOAuthCreateParams`, and those two create a credential. An update combines `BetaManagedAgentsMcpOAuthUpdateParams` with `BetaManagedAgentsMcpOAuthRefreshUpdateParams`.

The corrected beta call rotates the credential in place:

```java
client.beta().vaults().credentials().update(credential.id(),
    CredentialUpdateParams.builder()
        .vaultId(vault.id())
        .auth(BetaManagedAgentsMcpOAuthUpdateParams.builder()
            .accessToken("xoxp-new-...")
            .expiresAt(OffsetDateTime.parse("2026-05-15T00:00:00Z"))
            .refresh(BetaManagedAgentsMcpOAuthRefreshUpdateParams.builder()
                .refreshToken("xoxe-1-new-...")
                .build())
            .build())
        .build());
```

It sends the new access token, that token's expiry and the new refresh token in one request.